**Q: A customer asked our support team who at their company will hear about it if our app gets close to its budget under Linked billing. Does Anthropic notify anyone?**

Yes. In Linked billing (beta, part of Claude Platform OAuth), Anthropic emails the members of the customer's organization who hold the Admin or Billing role. One trigger is spend reaching 80 percent of the spend cap, the monthly limit that the customer sets for your app. With a $200 USD cap, for example, that point is $160.

The same members also get an email when the connection is first made and when the customer unlinks your app. Your support team can tell the customer that these messages come from Anthropic and go to their Admin and Billing members.